**Quick triage please: 404, 409 and 413 from the Claude API. What do I do for each?**

**404 `not_found_error`:** the requested resource wasn't found. Verify the endpoint path and any resource IDs in the request URL.

**409 `conflict_error`:** the request clashes with a resource's current state, for example because the resource was modified concurrently or a value that must be unique is already in use. Resolve the conflict first, then retry.

**413 `request_too_large`:** the request exceeds the maximum number of bytes, and that maximum depends on the endpoint. On the first-party Claude API it is 128 MB for the Messages API and the Token Counting API, 256 MB for the Batch API, and 500 MB for the Files API.